**Q: So the confidence number in the Zoom plugin's example router is just a count of matched signals mapped to a score?**

That's how it works. The example `zoom-general` router in the Zoom plugin from Anthropic's knowledge-work-plugins repository uses `confidenceFromSignals`, which counts how many boolean keyword signals are true for the query and returns one of four values:

```ts
function confidenceFromSignals(s: Signals): number {
  const hits = Object.values(s).filter(Boolean).length;
  if (hits >= 4) return 0.9;
  if (hits >= 2) return 0.78;
  if (hits === 1) return 0.65;
  return 0.5;
}
```

Four or more true signals score 0.9, two or three score 0.78, exactly one scores 0.65, and none scores 0.5. A query whose only matching phrase is "component view" scores 0.78, because that phrase sets both `meetingEmbed` and `meetingCustomUi`.